Two founders run a consultancy, and a holding company owns exactly half of its outstanding shares. As they prepare a contribution to Anthropic's Terraform provider, they ask whether a half stake is enough to tie the holding company to them under the contributor terms.

It is enough. The Anthropic Terraform project's Individual Contributor License Agreement (CLA) v2.2 treats a contributing entity and the entities linked to it by control as a single Contributor, and it gives three alternative meanings of "control":

1. the power, direct or indirect, to cause the direction or management of the entity, whether by contract or otherwise;
2. ownership of fifty percent (50%) or more of the outstanding shares;
3. beneficial ownership of the entity.

Any one of the three suffices. Because the share test reads "or more," a stake of exactly 50% meets it.